The text editor tool (`text_editor_20250728`, named `str_replace_based_edit_tool`) and the bash tool (`bash_20250124`, named `bash`) are typical companions to Claude's computer use tool. All three go into one `tools` array of a Messages API request. This Python SDK example declares them for `claude-opus-5-6`:

```python
client = anthropic.Anthropic()

response = client.messages.create(
    model="claude-opus-5-6",
    max_tokens=1024,
    tools=[
        {"type": "computer_toolset_20260801"},
        {"type": "text_editor_20250728", "name": "str_replace_based_edit_tool"},
        {"type": "bash_20250124", "name": "bash"},
    ],
    messages=[{"role": "user", "content": "Save a picture of a cat to my desktop."}],
)
print(response)
```